Address matching for **Test users** on a Sign in with Claude app (beta) is exact apart from letter case. An entry of `Name@Example.com` matches a Claude account registered as `name@example.com`. A plus suffix is another matter: `name+test@example.com` and `name@example.com` are two different addresses. Ask each tester for the email address on their Claude account and enter that one in the Claude Console.